**Q: So I get a fresh batch of rows every so often, some brand new and some that are updates to rows I already have in a Delta table. What's the Databricks way to load both kinds in one statement?**

That operation is an upsert (update or insert), and the `sql-queries` skill in Anthropic's data plugin writes it for Delta Lake in Databricks SQL as a `MERGE`. The `ON` clause matches rows of `source` to rows of `target` by `id`. Matched rows are handled by `UPDATE SET *`, and rows with no match are handled by `INSERT *`.

```sql
MERGE INTO target USING source
ON target.id = source.id
WHEN MATCHED THEN UPDATE SET *
WHEN NOT MATCHED THEN INSERT *
```